**Self-check: true or false on Managed Agents clients in Ruby**

Judge each statement about Claude Managed Agents with the Ruby SDK (`client.beta.sessions.events`), then read the answer.

**1. "When a session requests my custom tool, I can run it straight away."**
False. First read `evaluated_permission` on the `agent.custom_tool_use` event. An `ask` needs confirming before the tool executes.

**2. "A custom tool call marked `deny` should get a result explaining that it was skipped."**
False. A denied call is left alone: it is not executed and not answered.

**3. "The output of a permitted custom tool goes back as `user.custom_tool_result`."**
True. The ID is that of the `agent.custom_tool_use` event:

```ruby
client.beta.sessions.events.send_(session.id, events: [{
  type: "user.custom_tool_result",
  custom_tool_use_id: "sevt_abc123",
  content: [{type: "text", text: "All 42 tests passed."}]
}])
```

**4. "In `result: approve(event) ? "allow" : "deny"`, the SDK supplies `approve`."**
False. The developer writes it, either to ask a person or to apply a rule of their own.

**5. "With no one watching the run, allowing all paused calls is a reasonable way to keep it moving."**
False. Unattended runs answer `"deny"`, and a blanket `"allow"` is never acceptable.

**6. "On reconnecting, I list past events and then open the stream."**
False. The order is reversed: `stream_events(session.id)` comes first so that live events buffer. Next, `client.beta.sessions.events.list(session.id).auto_paging_each` fills a `Set` (after `require "set"`) with past IDs. Last, the stream is tailed, skipping IDs already in the set.

**7. "Events found in the history never need a reply."**
False. An `ask` there with neither a confirmation nor a result is still waiting, and the client must answer it.